"Do I need one integration for numbers, another for research and a third for analysis?" asks a technology lead at an asset manager, who is planning which outside services the firm's AI tools should connect to. She also wants to know who else depends on this kind of information.

For Trepp's content, one connector covers all three. Trepp describes TreppMCP, its connector on the Claude marketplace, as a single gateway to three layers: Trepp's data, its knowledge and its analytics. On the question of who uses it, Trepp says this is the same intelligence relied on by lenders, investors, servicers, rating agencies and regulators. The technology lead can therefore plan for one entry point, TreppMCP, to reach those three layers of Trepp's offering.